**Job outlived our stored history**

*Our backend keeps only recent turns. An overnight export finally finished, but the turn where Claude called the async tool is long deleted. Can I send the result alone to the Messages API?*

Not by itself. A late result, meaning one sent after the call's first running result, needs the call and its results to still be in `messages`. Otherwise you get a 400: ``unexpected `tool_use_id` found in `tool_result` blocks``. Trimming history causes this, and so does dropping the messages before a `compaction` block.

If a copy of those messages exists, put them back, including the call and its results. Without one, drop every result of that call. Claude can still get the export's output from a later tool call, such as one to a status-reporting tool.